Better listing copy and corrected catalog data start from material that the store operator provides. A suggested promotion or new price stays inside the store's guardrails and comes with a preview of the margin. A campaign draft spells out its budget, its placements, and its audiences. An operations team or platform seller gets these three kinds of help from the merchant agent, the store-side agent in Claude for commerce, an open-source blueprint for building commerce agents on Claude.